Suppose a Claude API application has six tools, or calls all of its tools on each request, or has definitions that add up to under 100 tokens in total. On-demand discovery through the tool search tool is not the preferred choice for any of these setups. With fewer than 10 tools, or either of the other two conditions, standard tool calling without tool search fits better.